**Extending the prompt cache from five minutes to one hour on a gateway**

Before lengthening cache lifetime through a Claude apps gateway, verify that upstreams support the one-hour TTL on every model the gateway serves. If an upstream rejects it, the request fails with no five-minute retry from the gateway or Claude Code. With v2.1.242 or later on both gateway server and clients, edit the policy's existing `settings`, `cli`, or `code` block and restart:

```yaml
managed:
  policies:
    - match: {}
      cli:
        promptCacheTtl: 1h
        subagentPromptCacheTtl: 1h
```

Main-conversation caching follows `promptCacheTtl`; subagents, workflows, and background requests follow the optional `subagentPromptCacheTtl`.